`client.beta.organization.rbac_roles.permissions.list()` is how the Python SDK calls `GET /v1/organizations/rbac_roles/{rbac_role_id}/permissions`, the Admin API endpoint returning a Claude Enterprise custom role's permissions under the `read:members` scope. Features that are not enabled for the organization have their rows omitted. A page can therefore hold fewer rows than `limit` even though `has_more` is `true`.

```python
client = anthropic.Anthropic()

permissions = client.beta.organization.rbac_roles.permissions.list(
    "rbac_role_01CdEfGhIjKlMnOpQrStUv", limit=20
)

for permission in permissions:
    print(permission.action)
```